# Choosing how to run a database migration in the email-agent demo

The email-agent demo in the anthropics/claude-agent-sdk-demos repository keeps its emails in an SQLite database at `database/emails.db`. A migration is an SQL file that changes the schema of that database. The demo supports three ways to apply one: by hand with the SQLite CLI, inline with Bun, or from a TypeScript file. All three target the same database file, so the choice depends on the tool you have at hand. The examples below apply `add-imap-uid.sql`.

**Pick the SQLite CLI when `sqlite3` is available and you want a single command.** The shell feeds the SQL file into the database:

```bash
sqlite3 database/emails.db < database/migrations/add-imap-uid.sql
```

**Pick inline Bun when you want to use Bun without creating a script file.** The script goes to `bun run -e` as a quoted string. It opens the database through `bun:sqlite`, reads the SQL as UTF-8 text and executes it:

```bash
bun run -e "
import { Database } from 'bun:sqlite';
import { readFileSync } from 'fs';

const db = new Database('database/emails.db');
const migration = readFileSync('database/migrations/add-imap-uid.sql', 'utf-8');
db.exec(migration);
console.log('Migration complete!');
"
```

**Pick TypeScript when the migration should live in code.** The steps match the inline version:

```typescript
import { Database } from "bun:sqlite";
import { readFileSync } from "fs";

const db = new Database("database/emails.db");
const migration = readFileSync("database/migrations/add-imap-uid.sql", "utf-8");
db.exec(migration);
console.log("Migration complete!");
```

The second and third options both import `Database` from `bun:sqlite`, while the first relies only on the `sqlite3` command. The inline form uses single quotes inside the script because double quotes wrap the whole argument.